**`discover_zapier_actions`**

`discover_zapier_actions` is the Zapier MCP tool that the build-connector skill in Anthropic's small-business plugin uses to check whether an app is on Zapier. Claude calls it with the exact product name and reads back the read, write and search action totals and the category. If nothing comes back, the app isn't on Zapier. The call also supplies `selected_api`, the app's API identifier used in later calls, which must be copied verbatim and never guessed or constructed. Zapier's own example is that Gmail is `GoogleMailV2CLIAPI`, not `GmailCLIAPI`.